Before a board meeting, a trustee wants to know whether campus-wide AI licenses get used or sit idle. Anthropic's case study on Syracuse University, which gave Claude to all students, faculty and staff in October 2025, offers figures he can cite with that attribution. It reported a weekly active usage rate of 80-90% among licensed users. Most conversations included file uploads rather than text-only prompts. From October through April, student peak daily active users grew 394% and staff grew 214%, with steady increases across all categories of user. Use also reached the top of the organization: 123 of the 139 members of Syracuse's university leadership team were actively using Claude, which the case study read as a sign of top-down institutional commitment.